**Cache diagnostics eligibility**

Cache diagnostics, used by sending `diagnostics` on `/v1/messages` in the Claude Messages API, briefly retains a fingerprint made of cryptographic hashes and token-count estimates so that it can be compared against the next request. Prompts and Claude's outputs are not stored. Its zero data retention rating (Legacy ZDR and the beta Enterprise Frontier Safeguards ZDR) is "Yes (qualified)", which means a bounded technical artifact is kept briefly. Unlike prompt caching itself, cache diagnostics is not HIPAA eligible.